A content manager named Tomás brainstorms with Claude, then copies the text into his social media tool, and later opens that tool again to see how a post did. He would like all of these steps to happen in one place.

If his tool is Ordinal, a social media platform for business-to-business teams, the Ordinal connector in the Claude marketplace addresses this. The connector lets Claude work inside his Ordinal workspace. According to the listing, a user can go "from idea to published post, and from published post to results, without leaving the conversation."

In practice Tomás can have Claude capture an idea, draft and schedule the post, and afterward pull analytics on post performance, all in the conversation with Claude.